The stopping condition of an eval hill-climb, the rule that ends the run-edit-rerun loop on a Claude-powered app, is phrased against whichever metric the chosen goal names. It is one of three things that the goal fixes. The second is the primary target, which the analyzer that reviews results is pointed at every round. The third is the set of guardrails: each remaining recorded metric becomes a constraint that may not regress outside noise, and the loop makes no attempt to improve it.